A graduate student named Tobias wrote a Claude Code plugin with skills for cleaning up lab data, and two bench mates want to try it this afternoon. He assumes he has to put it online somewhere first.

He doesn't. A plugin is a directory of components such as skills, agents, hooks, and MCP servers, and the simplest way to share one with a few people is to hand them that directory or a `.zip` of it. Nothing needs to be published. Each bench mate can then start Claude Code with the `--plugin-dir` flag, which accepts either a plugin's root directory or a `.zip` archive and loads it for one session:

```bash
claude --plugin-dir ./lab-data-plugin.zip
```

If the group grows and wants Tobias's updates, he can list the plugin in his own marketplace instead.